**Building workflows with the Tines 3B connector**

The Tines 3B connector lets Claude build workflows directly on the Tines 3B platform. Its Claude marketplace listing names the stages: create a workflow, author and edit its steps, run code in a sandbox to test those steps, checkpoint the changes, and publish live. Publishing works differently in git-synced spaces, where changes go out as a pull request to the connected repo instead.